**`Organization.Webhooks.RegenerateSigningSecret` (Anthropic Go SDK, beta)**

`client.Beta.Organization.Webhooks.RegenerateSigningSecret` regenerates the signing secret of an organization webhook endpoint. It is a beta method of the Anthropic Go SDK. The arguments are a context, the `webhookEndpointID` string and a `body` of type `anthropic.BetaOrganizationWebhookRegenerateSigningSecretParams`. The method sends POST /v1/organizations/webhooks/{webhook_endpoint_id}/regenerate_signing_secret and returns `*anthropic.BetaOrganizationWebhookEndpointSigningSecret` together with an error.

```go
client.Beta.Organization.Webhooks.RegenerateSigningSecret(
	ctx context.Context,
	webhookEndpointID string,
	body anthropic.BetaOrganizationWebhookRegenerateSigningSecretParams,
) (*anthropic.BetaOrganizationWebhookEndpointSigningSecret, error)
```